**The `resource` parameter in MCP authorization**

The `resource` parameter comes from RFC 8707 Resource Indicators, a mechanism that binds a token to its intended audience. That binding happens only when the authorization server supports the capability. The Model Context Protocol (MCP) authorization specification, version 2026-07-28, nevertheless says that MCP clients MUST include `resource` in two places: authorization requests and token requests. The stated reason for the requirement is to enable current and future adoption of Resource Indicators.